**I called `applyFlagSettings()` twice with different bits of `permissions`, expecting them to add up. The first set vanished. Why?**

Successive calls shallow-merge top-level keys and don't deep-merge. In the TypeScript Agent SDK, the `Query` method `applyFlagSettings()` changes settings on a running session in streaming input mode. When a second call passes `{ permissions: {...} }`, that object replaces the entire `permissions` object from the prior call.

Different top-level keys do accumulate: setting `permissions` in one call and `model` in another leaves both in place. For nested values under the same key, keep the full object in your application and send the complete `permissions` object each time, including the parts from the earlier call that you still want.